A developer following setup instructions for a shipping-invoice reconciliation tool wonders whether the steps fit, because the tool calls Claude Models on Google Cloud (Google managed). The goal is to let freight customers pick who holds their safety data.

Offering Enterprise Frontier Safeguards (EFS), which does that, is in beta on five platforms, and two have their own route. On Claude Models on Google Cloud (Google managed), use the Google Cloud setup steps for platforms in place of the standard ones. On Amazon Bedrock (bedrock-runtime), a dedicated guide, Offer Enterprise Frontier Safeguards on Amazon Bedrock, covers applying and setting up. The other three are the Claude API, Claude Platform on AWS and Claude Models on Google Cloud (Anthropic managed). A company with a Business Associate Agreement with Anthropic can't currently use EFS on the two platforms with their own route.